Five kinds of failure are anticipated when Claude works with Canva through the canva-creator skill of Anthropic's small-business plugin (anthropics/knowledge-work-plugins). A missing scope or wrong tier appears as `PERMISSION_DENIED`, a wrong design ID as `DESIGN_NOT_FOUND`, a template field name mismatch as `AUTOFILL_FIELD_NOT_FOUND`, too many requests as `RATE_LIMIT_EXCEEDED`, and a failed asynchronous job as `JOB_FAILED`. These five make up the error code table in the skill's Canva Connect API reference.